Wanting to try the new Google Cloud setup without cluttering a team channel, Noor, a marketing analyst, sent `@Claude` a direct message asking it to read a storage bucket. Claude reported HTTP 403 with a reason starting:

```text
request blocked: federated connections work only in agent sessions
```

The cause is where she asked. A Claude Tag Google Cloud identity connection is a federated connection: Claude exchanges a short-lived token that names the organization and the agent, which is Claude's identity in one Slack channel. Federated connections work only in agent sessions, such as a Slack channel. A direct message with `@Claude` is a personal session and runs under the person's own account, so the request is blocked.

Noor should test again from a new thread in a Slack channel where the connection applies.